After switching his import script to the newer identifier, a developer finds blank cells for the oldest rows in his list of newly created Claude Console organizations.

The gap comes from two fields on the `platform_organization_created` activity in the Claude API's compliance activity feed (`GET /v1/compliance/activities`). This activity records that an owner created a Claude Console organization under the same parent organization. The older field, `created_organization_id` (for example "org_01HX..."), is deprecated, and `created_organization_uuid`, the UUID of the created organization, should be used instead. However, `created_organization_uuid` is optional and is not set on events recorded before the field existed.

His Python script can prefer the UUID and fall back only when it is missing:

```python
org = activity.get("created_organization_uuid") or activity["created_organization_id"]
```